**Worked example: a product-manual assistant that shows its sources**

A developer is building a support assistant on the Claude Messages API. Customers ask questions about a long product manual, and the answers should point back to the material they draw on.

*Step 1: supply the material.* The manual exists as plain text. The Messages API has supported plain text documents since January 23, 2025, and custom content documents since the same date, so the developer sends the manual as a plain text document.

*Step 2: attribute the answers.* The developer uses citations, which launched in the API in that same release. With citations, Claude can provide source attribution for the information in its answer.

*Step 3: avoid paying in full for repetition.* The manual is identical from one customer question to the next. Prompt caching is designed for reusing prompt content, with savings of up to 90 percent in cost and up to 80 percent in latency. The developer places the manual first and sets a cache breakpoint. Under the behavior introduced on January 15, 2025, the API then reads automatically from the longest previously cached prefix. The exact price of a cache read varies by model.

*Step 4: plan for rate limits.* This workload has large inputs and short outputs. That distinction matters because the Messages API, since November 20, 2024, applies separate limits for input tokens per minute and output tokens per minute in place of its former single tokens-per-minute limit.